What should a skill tell an agent first, and which instructions belong in it? Anthropic's single agent loop kit answers that the body starts by describing the target: one or two sentences on what a good result looks like.

```markdown
# Name

One or two sentences on what a good result looks like here.
```

Next come only the non-obvious steps, in sequence, each paired with why it is done and with the tools named. Whatever the model would do without being told stays out. Those steps go under the heading "How to do it" in `skill/templates/skill-template.md`, the skill template in the repository anthropics/single-agent-loop-kit.